Backstage at a community theater, the stage manager's iOS 27 app answers questions about a full play script that goes out with every request. Rehearsal breaks are long, so the developer hunts for a setting that keeps the script remembered longer and marks exactly where the reusable text ends.

That reuse is prompt caching. The app calls Claude through Claude for Foundation Models, Anthropic's beta Swift package for Apple's Foundation Models framework, and the package applies prompt caching automatically. No code switches it on, and no code tunes it. The cache TTL (time to live, how long cached content lasts) is fixed from the developer's side, and so is the placement of cache breakpoints (the markers for which part of a prompt is cached). Apple's provider protocol has no representation for either control, so the developer stops looking for the setting and leaves caching to the package.